# Architecture Decision Record: Memory Layout for an On-Call Assistant

**Context.** Our on-call assistant runs on Claude Managed Agents, with sessions created from the Python SDK. It needs knowledge that survives between sessions, so it uses memory stores (public beta): workspace-scoped collections of small text files attached through `resources[]`. Some sessions run on cloud sandboxes and others on a `self_hosted` environment.

**Decision.** Each session mounts three stores.

| Store | Owner | Lifecycle | `access` |
| --- | --- | --- | --- |
| Runbooks | Platform team | Revised occasionally | `"read_only"` |
| Service notes | Service team | Grows with each incident | `"read_write"` |
| Engineer preferences | One engineer | Follows the person | `"read_write"` |

**Rationale.** Attaching several stores suits memory whose parts differ in owner or lifecycle, and `access` is set per store. Shared reference can stay read-only while personal notes remain writable. Three stores leave five of the 8 allowed per session.

**Consequences.**

- Files the agent writes under `/mnt/memory/<store-name>/` are saved to the store. They generate memory versions, the immutable `memver_...` snapshots, in the same way as host-side `memories.update` calls, so agent edits and our own edits share one audit trail.
- Cloud sessions work against a live FUSE mount. Self-hosted sessions use the same path, but it holds a copy that `EnvironmentWorker` downloaded and reconciles on an interval.
- A note written in a self-hosted session reaches a colleague's session only once the worker has synced. Handoffs during an incident must allow for that delay.
- When a self-hosted copy and the store conflict, the store's content is kept. The shared service-notes store is the likeliest place for this.
- On self-hosted sandboxes, `bash` can still alter the local copy of the read-only runbooks.
- Credentials, API keys and tokens stay out of all three stores and go in vault `environment_variable` credentials.